Ravi has two jobs for Claude Code: an authentication refactor that he wants on Opus and a test run that he wants on Sonnet. He assumed all background sessions had to share one model.

They don't. Each background session can use its own model. In agent view (`claude agents`, research preview), he enters these four lines one after another in the dispatch input:

```text
/model opus
refactor auth
/model sonnet
run the test suite
```

The refactor is dispatched on Opus and the test run on Sonnet, because each `/model` choice applies to the sessions dispatched after it. That choice stays in the current window and isn't saved to settings.

When Ravi starts a session from the shell instead, passing `--model` together with `claude --bg` overrides the model for that single session.